Admin API credentials are what every Rate Limits API endpoint on Claude Platform asks for. Three kinds qualify: a Console Admin API key, an access token that has the `org:admin` scope, and a personal or service account key scoped to the organization. That third kind holds the permissions of the user or service account behind it. Any key scoped to a single workspace, workspace keys included, doesn't work.